An open-source maintainer keeps a set of Plugins in a public repository on GitHub. After reorganizing the folders, he wonders whether claude.ai would still accept the collection, and he would prefer to find out before hooking anything up.

The Claude API has a dry run for this among its beta organization endpoints, named Validate Plugin Marketplace Repository. A plugin marketplace is a collection that Plugins live in, and this endpoint checks whether a marketplace held in a public GitHub repository would synchronize into claude.ai.

```
POST /v1/organizations/plugin_marketplaces/validate_repository
```

The check neither connects the marketplace nor stores it, so after the call his repository remains unconnected. The endpoint is described for public GitHub repositories, which matches his case. For a marketplace packaged as a `.zip` of its directory, the companion endpoint is `POST /v1/organizations/plugin_marketplaces/validate_archive`.